Is caching already set up in this Claude API application, and what does real traffic show? Answering takes two looks. One goes to the request-building code, to see whether any requests contain `cache_control` breakpoints. The other goes to observed usage, at the values of `cache_read_input_tokens` and `cache_creation_input_tokens`. If the application logs `response.usage` per request, a representative day of logs makes the cache hit rate a measurement at zero API cost. Both looks belong to the caching item of a cost profile.